**I assumed the Automations.app AEO & AI Overview Optimizer plugin was just a content rewriting tool. Is that all it does?**

No, answer-first content is one topic among several. The plugin's listing in the Claude plugin marketplace says that its 16 Agent Skills cover diagnosing visibility, answer-first content, original proof, attribution, and inclusion and preview controls. They also cover Search Console AI reporting, query groups, analytics and editorial experiments. The skill names show the spread. `aio-answer-first-rewrite` handles rewriting, while `aio-aggregation-reconciliation` deals with mismatched Search Console generative AI totals, and `aio-inclusion-control-review` addresses a site's intended participation in Google Search generative AI features. So the plugin spans diagnosis, writing, controls and measurement for AEO and Google AI Overviews.